**Q: Our finance manager needs to handle billing for Claude Enterprise. I assumed I'd have to make her an Owner. Is that the only way?**

No, an admin delegation role covers this. In Claude Enterprise, a custom role can carry part of the administration without granting the Owner role. You could create a "Finance" role with Billing access and no chat or Claude Code capability at all, because a role with admin permissions doesn't need any user capabilities. The reverse holds too: a role with user capabilities doesn't need admin permissions. Mixing the two is also possible, as in an "Engineering Lead" role that pairs Claude Code with Analytics view access. Admin permissions are set on the role's Permissions tab under Organization settings > Roles.